Sending mail, editing calendars and files, sending Teams chat, and mailbox settings are permissions that an administrator can grant in a third-party (3P) Claude Desktop deployment. The grant is made through managed configuration, an ability added on 2026-07-07 in v1.19367.0. Together these permissions are the Microsoft 365 write scopes.